`SessionCreateParams` for an MCP-enabled agent in Claude Managed Agents (beta) is assembled from four calls in the Anthropic Java SDK. `.agent(...)` identifies the agent by ID and version through `BetaManagedAgentsAgentParams`. `.environmentId(...)` selects the environment. `.asyncTools(...)` receives a `BetaManagedAgentsSessionAsyncToolsEnabledParams` built with no setters. `.addVaultId(...)` attaches the vault that holds credentials for the agent's MCP server URLs.

```java
var session = client.beta().sessions().create(SessionCreateParams.builder()
    .agent(BetaManagedAgentsAgentParams.builder()
        .id(agent.id())
        .version(agent.version())
        .build())
    .environmentId(environment.id())
    .asyncTools(BetaManagedAgentsSessionAsyncToolsEnabledParams.builder().build())
    .addVaultId(vault.id())
    .build());
```